To keep Claude Code (v2.1.234 or later) from picking up a task on its own once a claude.ai usage limit resets, open `/config` and disable **Continue automatically at usage limit**. Typing `/config autoContinueAtUsageLimit=false` does the same in one step and is accepted in `-p` runs too. That shortcut goes one way only: since enabling the feature allows Claude to run unattended, the `key=value` syntax cannot re-enable it. In your user settings, the equivalent is giving `autoContinueAtUsageLimit` the value `false`.